**Replying to a refused call changes nothing**

Aisha's support agent asked to use her refund function, and the server refused. To be tidy, her client sends back its own message saying "refund not permitted, please escalate", yet that text has no influence on the session.

This is the expected behavior in Claude Managed Agents (beta). An `agent.custom_tool_use` event with `evaluated_permission` set to `deny` describes a call that the client is not meant to run. The server closes it on its own with an error result, and a `user.custom_tool_result` that the client sends for that id has no effect.

```json
{
  "type": "agent.custom_tool_use",
  "name": "issue_refund",
  "evaluated_permission": "deny"
}
```

(Other fields are omitted.) Aisha can delete the reply branch. On `deny`, her handler skips the refund function and sends no result for that id.